**Phrases that get a document flagged as an admission**

"Delete this." "Don't put this in writing." "I know how this looks." "I shouldn't have." Wording like this signals an admission, whether stated outright or implied, and a document that carries it is meant to be pulled out of the batch for the attorney. These four phrases are the examples listed under the fourth pull criterion of the internal-investigation skill, which belongs to the employment-legal plugin in Anthropic's claude-for-legal GitHub repository. A match on this criterion alone is enough to surface the document.